**Plain-language labels for errored plugin scans**

*Our dashboard shows raw values from the Claude Plugins API. When a version's content scan has `status` `errored`, what can `reason` hold, and how would you label each value for non-engineers?*

Four labels cover it:

- `scan_invalid_archive`: the scan refused the version's archive or could not process it.
- `scan_did_not_finish`: the scan never finished, or its result is no longer available.
- `scan_unavailable`: the scan could not run, or its result is unavailable at the moment.
- `null`: a compliance configuration, such as customer-managed encryption keys or zero data retention, prevented the scan.

Give `null` a label of its own, since it has a meaning and is not a missing field. Requests that send the `ce-plugins-2026-09-01` beta receive the three strings with hyphens in place of underscores.